A freelance consultant has a pitch tomorrow and only rough notes. She needs slides that look finished and carry the right branding before she can put them in front of a client.

The Canva interactive connector in Claude is meant for this sequence. She first creates a presentation outline, then customizes branding and design in real time to produce a client-ready deck. Canva was one of nine tools Anthropic listed on January 26, 2026 when it brought interactive connectors to Claude. These connectors rely on MCP Apps, an extension to the Model Context Protocol, to show a tool right in the conversation, so she can see the work and collaborate on it as it happens. Apps are connected from the "featured" section at claude.ai/directory.